**Q: We're a small agency juggling a dozen clients, some of them selling in more than one marketplace. Would Adspirer suit that, or is it meant for a single business?**

Adspirer's Claude marketplace listing says the agent is "Built for agencies and in-house teams," so it is aimed at both situations. Three listed features bear on agency work. It offers multi-account and multi-marketplace management. It produces client reporting across your whole book, meaning the full set of clients you serve. And it lets you switch between brands in conversation, so you can move from one client to another while chatting. The plugin's tools include one called `switch_primary_account`.